**Choosing a Zoom Architecture: The choose-zoom-approach Skill**

Anthropic's knowledge-work-plugins repository on GitHub includes a partner-built Zoom plugin, a Claude plugin for planning, building and debugging Zoom integrations. One of its skills, choose-zoom-approach, helps select the right Zoom architecture for a use case. Its file, `partner-built/zoom-plugin/skills/choose-zoom-approach/SKILL.md`, begins with this frontmatter:

```yaml
---
name: choose-zoom-approach
description: Choose the right Zoom architecture for a use case. Use when deciding between REST API, Webhooks, WebSockets, Meeting SDK, Video SDK, Zoom Apps SDK, Zoom MCP, Phone, Contact Center, or a hybrid approach.
user-invocable: false
---
```

The skill calls each of these options a surface. Its governing rule fits in one sentence: "Pick the smallest correct Zoom surface for the job, then layer in only the supporting pieces that are actually required." The order matters in that rule. The primary surface comes first, and a supporting piece is added only when the job requires it.

To find the primary surface, the skill supplies a table that pairs problem types with surfaces. Two of its rows are direct matches by name. Phone workflows go to the Phone surface. Contact Center or Virtual Agent flows go to the Contact Center or Virtual Agent surface.

The skill also fixes the shape of the answer. It instructs Claude to deliver four items:

1. One recommended path
2. Minimum supporting components
3. Hard constraints and tradeoffs
4. Immediate next implementation step

The first two items mirror the governing rule: a single path corresponds to the smallest correct surface, and the minimum components correspond to the pieces that are actually required.